"One posture, not five exceptions" describes how a regulated function is handled in a Claude Enterprise deployment, using the ordinary system and no special machinery. In the Claude Academy example of Pluto's Payments & Trust, the posture covers:

- Structure: its own group
- Access: the same surfaces (products) as neighbors, Claude Code held until visibility reporting is in place, read-only connectors
- Governance: approve-first
- Spend: a group cap sized like any other, every increase request reviewed before approval
- Visibility: the shorter retention window, Compliance API on

An entirely regulated organization takes this set as its baseline.